At a travel-itinerary startup, a workspace's spending cap changed overnight. The engineer who changed it has an IAM policy with no write actions on workspaces, so the team searches its policies for a mistake.

The explanation lies in the Claude Console for Claude Platform on AWS, which principals open through the IAM action `aws-external-anthropic:AssumeConsole`. The Console has two roles, Admin and Developer. An Admin session can change settings that sit outside IAM, such as spend limits for the organization and for each workspace. Some Console pages also bypass IAM action checks, and the Admin role can see request metadata on the **Logs** page.

The team should review who holds `AssumeConsole` and who signs in with the Admin role. That action belongs only with principals who may see and act on the whole organization.